Integration tests for a podcast-transcript search engine share a helper module whose type hints describe network plumbing: how requests travel and which proxy they use. Those hints were borrowed from the `anthropic` Python SDK, and on version 1.x they no longer resolve.

The 1.x release moved the SDK's HTTP layer from `httpx` to its maintained fork, `httpx2`, and removed four HTTP type aliases. The helper module should name the `httpx2` types directly:

| Removed in 1.x | Use instead |
|---|---|
| `anthropic.Transport` | `httpx2.BaseTransport` |
| `anthropic._types.AsyncTransport` | `httpx2.AsyncBaseTransport` |
| `anthropic.ProxiesTypes` | `httpx2.Proxy` |
| `anthropic._types.ProxiesDict` | `httpx2.Proxy` |

Two of the four lived in `anthropic._types`, so a search limited to top-level names misses them. Both the imports and every later reference need the new names.